A newsletter editor is checking captions before publishing a piece on Anthropic's May developer event. He needs the names and titles of the leaders who appeared on stage and who moderated their conversation.

Anthropic's May 12, 2026 recap of Code w/ Claude SF 2026 identifies them. Daniela Amodei, Co-founder and President, and Dario Amodei, Co-founder and CEO, took part in a fireside chat. The moderator was Ami Vora, whose title is CPO. Boris Cherny, the creator of Claude Code, also presented during the conference in San Francisco. The editor's caption for the fireside chat should therefore list two participants, both co-founders, and credit Vora as moderator. Cherny belongs in a separate caption as a presenter, described as Claude Code's creator. Code w/ Claude is Anthropic's annual developer conference.